`not_applicable` is the `sensitivity_labels.type` answer for kinds of file from which Anthropic doesn't read Microsoft Purview sensitivity labels, such as images and text files. It occurs in file frames, the messages that Inference hooks for Claude Enterprise sends to an AI security server in beta file checks. Labels say nothing about such a file. A person can also trigger the answer, for example by putting a labeled file in a ZIP file. The server should choose allow or deny from the frame's other fields, plus the content if it is sent.